**Our MCP tunnel page in Claude Enterprise lists several CAs under Certificates. How do I tell which one a given install uses?**

Print the fingerprint of the install's certificate authority (CA) and compare it with that list. The fingerprint is a SHA-256 value written as 64 hexadecimal characters, and it shows which entry under **Certificates** on the tunnel's page belongs to the install. If you have the CA file because you supply your own server certificate, run this from the directory that holds it:

```bash
openssl x509 -in ca.crt -noout -fingerprint -sha256 | cut -d= -f2 | tr -d : | tr A-F a-f
```

Otherwise, Helm installs read the CA from a Kubernetes secret, and Docker Compose installs read `data/ca.crt`. On a release before 3.0.0, ask your Anthropic account team for the fingerprint.